**What is this GrowthX thing I keep seeing among the Claude plugins? Is it a standalone app?**

GrowthX is a plugin listed in the Claude plugin marketplace, at claude.com/marketplace/plugins/growthx. The listing describes it as "GrowthX for Claude," and it works through the GrowthX connector. The tasks the listing names are content and site work: writing and editing briefs and articles, checking drafts against the workspace's Learned Rules, keeping the Context current, planning the strategy, analyzing the site and reading reports. All of these, by the listing's account, are done through the GrowthX connector.